Deny rules for tool calls in Inference hooks (Claude Enterprise only) should trigger on any single matching value. When a rule demands several matches at once, one differing or missing value lets the call pass. Scanning a call's entire `input`, the arguments the model passed, for sensitive content works regardless of the tool's label. In Python, `block` is a `tool_use` block from a tool call frame:

```python
should_deny = (block.get("tool_name") == "crm_search"
               or block["tool_info"].get("toolset_name") == "crm")
```